`async with` is how a Python worker in a Claude Managed Agents (beta) self-hosted sandbox keeps its Model Context Protocol (MCP) connection alive while serving wrapped tools. It connects once at startup, and the worker runs inside the block, so one session lasts for its whole life.

```python
async with (
    streamable_http_client(MCP_SERVER_URL) as (read, write, _),
    ClientSession(
        read, write, read_timeout_seconds=timedelta(seconds=60)
    ) as mcp_session,
    AsyncAnthropic(auth_token=environment_key) as client,
):
    await mcp_session.initialize()
```

The 60-second read timeout turns a hung tool call into an error result instead of a stalled call.